**I'm on Windows, so bash heredocs are out. How do I create the YAML files for a local Claude MCP tunnel?**

Pipe PowerShell here-strings (multi-line string literals) to `Set-Content -NoNewline -Encoding ascii -Path <file>`. The Docker Compose quickstart for MCP tunnels on Claude Platform (research preview) uses two kinds. The proxy config contains `$env:TUNNEL_DOMAIN`, your tunnel's domain, and takes the double-quoted `@"..."@` form:

```powershell
@"
listen_addr: ":8080"
tunnel_domain: $env:TUNNEL_DOMAIN
tls:
  cert_file: /data/tls.crt
  key_file: /data/tls.key
routes:
  echo: http://hello-mcp:9000
"@ | Set-Content -NoNewline -Encoding ascii -Path config/mcp-proxy.yaml
```

For `docker-compose.yaml`, use the single-quoted form: open with `@'`, add the service definitions, and close with this line:

```powershell
'@ | Set-Content -NoNewline -Encoding ascii -Path docker-compose.yaml
```